# Questions and Answers: Operating docket-watcher

These answers concern `docket-watcher`, a Managed Agent template in Anthropic's anthropics/claude-for-legal repository that monitors court dockets for active litigation matters.

**How does the agent know which matters to check?**
It reads `matters/_log.yaml` and each matter's `docket_id` and `court` from the deploying team's litigation-legal configuration.

**What if the firm keeps its authoritative matter list in a docketing system?**
The README advises fronting that system with an MCP, or running a scheduled sync into the config path.

**How often should it run?**
The recommendation is weekly for most matters. A daily run is recommended for any matter that has a hearing inside 14 days, any matter in `trial` or late-`discovery` posture, and any matter marked `risk: critical`.

**Does a run with no new filings mean that nothing happened?**
No. The README warns that "A quiet docket is not a clean docket." Clerks docket late, and a minute entry can arrive days after the event it records. The phrase "no new filings" is a statement about the feed and not about the case.

**Where do the results go?**
The deploying team decides and wires it up. The structured file `./out/deadlines.yaml` is for the docketing system to ingest. The narrative report can go to Slack, email or a matter management workspace.

**Who hears about urgent items?**
Critical flags route to whoever the team selects, or in the README's words, "whoever you want woken up."